Graham manages accounts for a commercial cleaning company and uses Claude Cowork for his daily work. He would like to pull lead details from Apollo.io into it, preferably without typing installation commands.

In Cowork, the Apollo plugin installs in one step through an install link given in the plugin's README:

```
https://claude.ai/desktop/customize/plugins/new?marketplace=apolloio/apollo-mcp-plugin&plugin=apollo
```

The link carries two values, the marketplace `apolloio/apollo-mcp-plugin` and the plugin name `apollo`. After clicking it, Graham should restart Cowork. The plugin is powered by the Apollo MCP Server, which Apollo.io built and which the installation configures automatically, and the restart ensures that this server starts correctly. He then authenticates with his Apollo account before using the plugin's commands.